Code that relies on an `undo_edit` command for the Claude API text editor tool won't find it after migrating to Claude Haiku 5.5 from Claude Haiku 3 or Claude Haiku 3.5. The tool version recommended for that migration doesn't include the command. The tool goes by this name:

```text
str_replace_based_edit_tool
```

Integrations that use the text editor should adopt that name together with its version identifier, `text_editor_20250728`.